Which IAM role can decrypt with your bucket's KMS key but holds no other permission on it? In Enterprise Frontier Safeguards (beta) customer-owned storage on Amazon S3, the role limited to `kms:Decrypt` reads and lists three prefixes (`slab/`, `media/`, and `slab-manifest/`), and its name ends in `read`. Putting Sealed Safety Data under `slab/` and `media/` is separate work, done by a role that has `kms:GenerateDataKey` as well as `kms:Decrypt`. That role's name ends in `ingest`.